Over its life, a workspace on Claude Platform on AWS can be created, read, updated, and archived, but never hard-deleted. Creating one is a `POST` to `/v1/organizations/workspaces`, authorized in IAM by `CreateWorkspace`, and a `GET` on that same path is authorized by `ListWorkspaces`. Adding `/{id}` targets one workspace, where `GET` maps to `GetWorkspace` and `POST` maps to `UpdateWorkspace`. The archive step, a `POST` to `/{id}/archive`, falls under `ArchiveWorkspace`.